**Q: `claude plugin validate` says my plugin name is reserved. Which names trigger that?**

The Claude Code validator rejects names that could pass as one of Anthropic's own plugins, with this error:

```
Plugin name "<name>" is reserved: it passes as one of Anthropic's own
```

Three patterns produce it:

- The name begins with `claude-`, `anthropic-`, `anthropics-`, or `cc-plugin-`.
- The whole name is `claude`, `anthropic`, `anthropics`, `claude-code`, or `claude-mods`.
- The word `official` sits next to `claude` or `anthropic`, as in `official-claude-tools`.

Changing capitalization won't get around the check, since it ignores case. Doubling up separators won't either, because any run of separators counts as a single one. Change `name` in the plugin's `.claude-plugin/plugin.json` manifest to something outside these patterns, for example `deploy-tools`.